Before recommending a stock, Hannah wants to know who the company competes with and whom it sells to. Her current method is reading filings one at a time and keeping a list of names in a notebook.

Claude's S&P Global integration handles this in the retrieval phase of a financial analysis. With it enabled, she can write:

```
Using S&P Global data, identify Microsoft's main competitors from SEC filings and retrieve their revenue growth and operating margins for comparison. Also pull Microsoft's key business relationships including major customers and strategic partners.
```

The request covers three things: the competitor list drawn from SEC filings, those competitors' revenue growth and operating margins, and the company's major customers and strategic partners. Hannah may need a separate subscription or API key from S&P Global to use its data.